# Code review: a cost request with a tenant usage key

A developer submitted this Analytics API request for a Claude for Government cost report covering October 2026. It uses a tenant usage key (beta), which reads across a tenant's organizations.

```http
GET https://<claude-for-government-host>/gateway-api/v1/organizations/analytics/cost?starting_at=2026-10-01T09:00:00Z&ending_at=2026-11-01T00:00:00Z&group_by[]=actor
x-api-key: <your-tenant-usage-key>
anthropic-beta: analytics-usage-cost-2026-08-24
```

**Path and headers: approved.** Tenant usage keys use the same paths and headers as other Analytics API requests. Fill in the host from **Settings > Admin API keys** in the tenant admin portal, which also has a sample curl command.

**`starting_at`: change.** This key type reads whole days, so both timestamps must be midnight UTC. Omitting `time_bucket_width` is correct, and `1d` is the value to use if it is ever added. When scheduling the job, remember that today (UTC) is dropped from a range, and that a range covering yesterday returns a 400 error until 01:00 UTC.

**`group_by[]=actor`: remove.** It returns a 400 error with a tenant usage key, as do `actor_ids[]` and `exclude_deleted_users`. Member-level figures need an organization's key.

**Suggested grouping:** `group_by[]=organization_id` splits rows by organization. It works only with a tenant usage key, like `organization_ids[]` (up to 100 `id` values from the response's `organizations`) and `allow_excluded_organizations=true` (reads the other organizations when one is excluded).

```http
GET https://<claude-for-government-host>/gateway-api/v1/organizations/analytics/cost?starting_at=2026-10-01T00:00:00Z&ending_at=2026-11-01T00:00:00Z&group_by[]=organization_id
x-api-key: <your-tenant-usage-key>
anthropic-beta: analytics-usage-cost-2026-08-24
```

**Parsing note:** Each row's `cost` object holds `currency`, `amount`, `list_amount`, and `requests`. The report must treat `amount` as US cents rather than dollars, and the figure leaves out usage on Anthropic-managed tiers.